The stuck-head row of the correlation table in the On-Call Kit's fictional example merge-queue reference (Anthropic's anthropics/oncall-kit) pairs two signals: depth growing with throughput near zero, and the head PR, the pull request first in line, failing the same required check repeatedly. Together they usually mean a stuck head, "one PR masquerading as a systemic stall." The reference directs Claude to propose evicting the head PR while a human takes the action. Depth should then drain at the usual rate. The row's fictional provenance is three incidents: INC-104, INC-116 and INC-126.